**Skills-only Claude plugin for an existing API or CLI**

Skills are the part of a Claude plugin that teaches Claude a developer's workflows, and in one case they can stand in for the MCP connector. When the product already has a public API or CLI that Claude can use directly, the plugin can omit the connector. Its skills then teach Claude to work through that API or CLI. A plugin made of skills alone is a complete plugin.